"Introduction to Claude Tag", a Claude Academy course, has two prerequisites. Claude Tag must be installed in the team's workspace, which lets it join channels there, and the learner must have access to it in one or more channels. Having used Claude in a chat is helpful but not required. Because some organizations limit Claude Tag to certain roles, a learner who gets an access message should ask their admin.